**Q: My calendar got approved weeks late. If a post's date has already gone by, HubSpot just publishes it right away, doesn't it?**

No. According to the social-content-engine skill in Anthropic's small-business plugin, HubSpot rejects a post whose `scheduledAt` (its scheduled time) is in the past and returns a validation error. The skill notes that this can happen when a content calendar was built on an earlier date and the owner stages it only after some dates have passed. In its example, a calendar is built on April 1st, the owner approves on May 15th, and staging without a check returns a 400 for the post set for "April 30th 10:00 AM".